**Zero attributed usage: bug in your code or gap in the report?**

Finding no usage under any end customer's `uprof_` ID doesn't settle whether your IDs reach Anthropic. Test it directly: send a request with a malformed ID such as `not-a-profile`, then the same request with a real one. A `400` followed by a success shows the API reads the ID on that path. Independent checks like this are needed because a usage report from the beta Usage and Cost Analytics API, grouped by `user_profile_id` and holding just a `null` row, might be omitting your user profiles.